**tres-erp-rule-suggestions and generic-only inventory accounts**

tres-erp-rule-suggestions is a TRES Finance plugin skill that guides Claude through creating ERP accounting rules for crypto organizations. One of its instructions covers `by_asset` mode, in which inventory is tracked by asset class. If the chart of accounts (CoA) contains only a generic inventory account, for example "Inventory Asset", and has no per-asset accounts, Claude should flag this to the user and recommend creating per-asset inventory accounts for significant assets. The skill says: "Do NOT silently map everything to a single catch-all."